**Q: I'm new to the Zoom Video SDK on Linux. I assume I have to open the command channel myself with a separate connect call after joining. Is that how it works?**

A: No separate connect call is needed. The command channel, which carries custom messages between participants in a session, connects automatically when you call `joinSession()`. The Zoom plugin's Linux example lays out the lifecycle in order. After `joinSession()`, the callback `onCommandChannelConnectResult(true)` fires when the channel is ready. From then on you send with `sendCommand(nullptr, msg)` for a broadcast or `sendCommand(user, msg)` for one participant, and incoming messages arrive through the `onCommandReceived(sender, command)` callback. The channel disconnects when you leave the session.